**Routing table: which Compliance API call retrieves this conversation?**

Work that Claude does in the cloud can be reached through two sets of endpoints, and the right one depends on how the conversation started. The remote session endpoints discussed here are limited to Claude Enterprise organizations, and coverage of some products is in beta. "Remote messages" below means `GET /v1/compliance/apps/sessions/remote/{session_id}/messages`.

| Conversation | Where it ran | Retrieve with |
| --- | --- | --- |
| Cowork session started on claude.ai web or mobile | Anthropic-managed cloud environment | Remote messages |
| Claude Tag session started in Slack | Anthropic-managed cloud environment | Remote messages |
| Claude Tag session started in Slack | Self-hosted runner pool | Remote messages |
| Chat in the unified Claude experience | Partly in the cloud | Chat endpoints (Get chat messages) |

The last row deserves attention. The chat endpoints return the chat together with the part that ran in the cloud. The sessions that such a chat continues in also show up in the remote session list, labeled with the `product_surface` value `cowork_remote`, which makes the remote transcript look like a substitute.

It is an incomplete one. User messages in the remote session leave out attached files and long pasted text, and they usually give no sign that such content exists. The chat record lists those items under `files`.

The gap runs in both directions, because the remote session can hold content that the chat lacks. An export that covers chats and remote sessions therefore contains most of this work twice, and both records should be kept. Discarding either one as a duplicate can lose content that exists only there.